Docker Compose is how you set up the Claude Enterprise MCP tunnel stack on a Linux host. The stack consists of a few containers from Anthropic's published images, and it connects private Model Context Protocol (MCP) servers to claude.ai using tokens that an Owner creates with the tunnel. Once the containers are deployed on the host and the Owner has added the connector, you test a tool call. The Docker Compose path ends with a tunnel from your Linux host and a connector that has been tested.